**What runs inside a self-hosted sandbox, and what runs the dispatcher**

A self-hosted sandbox for Claude Managed Agents runs on Alpine and comes with `bash`, `curl`, `jq`, `fetch.sh`, `worker.sh` and an `ant` binary; `image/Dockerfile` pins that binary, and the release notes say which one it is. The dispatcher, which assigns sessions to sandboxes, gets far less: its binary, a CA bundle and a distroless base. Versions for `linux/amd64` and `linux/arm64` ship with every `sandboxes-vX.Y.Z` release, tagged with that version. They are published under `us-docker.pkg.dev/anthropic-public-registry/sandboxes/` as `cma-sandbox` and `cma-dispatcher` respectively.